**How did the customer know the error code before we did?**

*We never show raw error codes in our UI, but a customer quoted `user_profile_already_linked` to us word for word. Are we leaking it somewhere?*

Your UI may be fine, because `auth.claude.com` gives it out in one case. In Claude Platform OAuth linked billing (beta), when the person's Claude organization is already connected through another of your app's user profiles, `auth.claude.com` asks them to contact you with this error code. That has already happened by the time the redirect carrying `error=user_profile_already_linked` and your `state` value reaches your app. For this cause, `error_description` starts `This organization already has an active connection`. Tell your support staff to expect the code from customers.